Someone chatting with Claude who has 25 photos to share cannot attach them all to one message, because the cap is 20 images per message. A 12 MB picture among them would also be too large, since each image is limited to 10 MB. These two numbers, 20 images per message and 10 MB per image, are the image limits of claude.ai.